`customize.meetingInfo` is an array in the Zoom Meeting SDK's Component View setup that lists which meeting details to show. It goes inside the `customize` object given to `client.init()`. The Zoom plugin's Embed Meetings example fills it with nine entries, shown below, and a second example sets it to an empty array, `[]`, which hides the meeting info.

```javascript
customize: {
  meetingInfo: ['topic', 'host', 'mn', 'pwd', 'telPwd', 'invite', 'participant', 'dc', 'enctype']
}
```